When a Zoom OAuth request fails over a scope mismatch, the error number is 4711. A refresh token that Zoom rejects as invalid shows up as 4735, and a redirect URI that does not match shows up as 4709. Knowing which problem belongs to which number tells a developer where to look first. These pairings come from the zoom-oauth skill in the partner-built Zoom plugin for Claude, published in the GitHub repository anthropics/knowledge-work-plugins.